Product type does not settle whether an offering built on Claude is promptable or non-promptable, the two classifications used on Claude Platform. Five types can land in either class: support assistants, domain or company-data assistants, meeting recaps, shopping assistants, and document or podcast summarizers. Small product decisions can change the answer. The platform's examples are typical versions of each product, and a developer's own product might work differently, so the developer classifies it by what its end customers can do.